**Design note: a Claude ticket router for a growing global product**

*Context.* Our support team serves customers in several languages. The product changes often, so ticket categories change with it. We have roughly forty labeled tickets.

*Goal.* Classify each customer support ticket by intent, urgency and other criteria using Claude. The plan is to write a classification prompt, deploy it, evaluate the routing and improve it.

*Why Claude rather than traditional machine learning (ML).*

- **Data.** Forty tickets fall far short of the massive labeled datasets that traditional ML requires. Claude's pre-trained model can work effectively from a few dozen labeled examples, so our preparation time and cost shrink.
- **Change.** When a launch adds a class or alters a definition, Claude can adapt without an extensive relabeling effort. Modifying a traditional approach after it is established takes heavy labor and a lot of data.
- **Languages.** We do not want to maintain one model per language or an extensive translation process, which is what traditional approaches typically demand. Claude's multilingual capabilities let it classify tickets in various languages directly.

*Routing inputs.* Intent alone will not decide the destination. Language, urgency, customer type and SLAs (service level agreements) may influence both routing and priority, so the design considers all four.

*Credentials.* The deployed router is a service, and it will reach the Claude API through Workload Identity Federation. Developers iterating on the prompt from their own machines will use CLI sign-in.